A coffee roaster's operations page shows how many cloud sessions each product line's project has used. Two projects cannot be filtered: one is an older kind, and the other has grown huge. The developer plans to fetch everything, sort it in code and present the totals as exact.

The first half of the plan matches the fallback for Claude's Compliance API. When `GET /v1/compliance/apps/sessions/remote` rejects `project_ids[]` with a 400 because the ID is a classic project, or because the named projects hold more than 5,000 sessions, list remote (cloud-run) sessions with no project filter and compare each one's `claude_project_id`. In Python, with `sessions` holding the listed sessions:

```python
matches = [s for s in sessions if s.get("claude_project_id") == project_id]
```

Calling the totals exact would be wrong, because the list without the filter leaves out some sessions. The page should label those counts as possibly partial.